**Checklist: first build of a Claude content moderation service (Python SDK)**

Work through these items in order when setting up moderation of user-generated content with Claude.

**Size the workload before naming a model.** The amount of data matters to the choice. When cost is a concern, a smaller model such as Claude Haiku 5.5 is an excellent option. Anthropic's estimate for a platform with 1 billion monthly posts puts Claude Haiku 5.5 at $3,610 USD a month, while Claude Opus 5 and Claude Opus 4.8 each reach $180,500 USD. Actual costs might differ.

**Write the requirements into a prompt.** Claude has to read your application's moderation needs correctly, and the prompt is where you define them. Anthropic's examples enclose the content as `<message>{message}</message>` and put the unsafe categories (the types of content to catch) between `<categories>` and `</categories>`, each on its own line.

**Send the request.** In Anthropic's examples, the finished prompt is stored in `assessment_prompt` and travels as one user message:

```python
client = anthropic.Anthropic()

response = client.messages.create(
    model="claude-haiku-4-5-20251001",  # Using the Haiku model for lower costs
    max_tokens=200,
    messages=[{"role": "user", "content": assessment_prompt}],
)
```

The model ID in this call is `claude-haiku-4-5-20251001`, whereas the $3,610 estimate is for Claude Haiku 5.5.

**Measure accuracy.** Moderation is classification, so the methods in the Claude Cookbook's classification recipe also apply to finding out how accurate your moderation system is.